**`/list-agents`: working directories**

`/list-agents`, the Claude Code command that lists the sessions Claude can reach, shows the working directory of each local session, meaning each session running on the same machine. The directory lets you tell same-named sessions apart when they run in different directories. There is one exception: while the current session is connected to Remote Control, Claude Code leaves working directories out of the output.